Hannah's insurance-software team reaches Claude through AWS. She needs to stop a bulk document-tagging job, and the snippet a colleague shared uses `api.anthropic.com` with an API key, while she holds AWS credentials.

On Claude Platform on AWS, canceling a Message Batch uses a regional host and a request signed with AWS SigV4:

```bash
curl https://aws-external-anthropic.$AWS_REGION.api.aws/v1/messages/batches/$MESSAGE_BATCH_ID/cancel \
    -X POST \
    -H 'anthropic-version: 2026-10-21' \
    --aws-sigv4 "aws:amz:$AWS_REGION:aws-external-anthropic" \
    --user "$AWS_ACCESS_KEY_ID:$AWS_SECRET_ACCESS_KEY" \
    -H "x-amz-security-token: $AWS_SESSION_TOKEN" \
    -H "anthropic-workspace-id: $ANTHROPIC_AWS_WORKSPACE_ID"
```

The region appears in both the hostname and the `--aws-sigv4` value. Her access key pair goes in `--user`, the session token in `x-amz-security-token`, and the workspace ID in the `anthropic-workspace-id` header. Cancellation is possible until processing ends, and non-interruptible requests in progress may still complete.